# Routines and scheduled tasks: one Claude Code feature, two names

A cloud scheduled task in Claude Code is a saved prompt, one or more repositories, and a set of connectors that run automatically in the cloud on a schedule, an API call, or a GitHub event. The feature is in research preview and is available on Pro, Max, Ultra, Team, and Enterprise plans. It used to be called routines, and the earlier word survives in several places.

**Where people see it.** The web page for creating and managing tasks is `claude.ai/code/routines`. In the CLI, `/routines` is an alias for `/schedule`. In some versions of the Desktop app used with a third-party provider, the sidebar entry reads **Routines**, the creation button reads **New routine**, and other labels use the old name too.

**Where programs see it.** The API for triggering a task keeps the earlier name in five places:

- the `/fire` endpoint path
- the endpoint's beta header
- the `type` in its response
- the `<routine-fire-payload>` tag
- the reference page, titled "Trigger a routine through the API"

The web address matters in practice because `/schedule` doesn't work everywhere. Inside a cloud session, submitting `/schedule` answers that the command isn't available in that environment. The command can also be blocked by how you signed in to the CLI. In either of those two situations, `claude.ai/code/routines` still lets you create and manage scheduled tasks, as long as your account there is on Pro, Max, Ultra, Team, or Enterprise and your organization's settings and roles permit it.